The `messages` argument of `$client->messages->create()` in the Anthropic SDK for PHP carries what is sent to Claude. Its value is an array of associative arrays, and each inner array has a `role` key and a `content` key. A single user message is written like this, with `$client` being an `Anthropic\Client`:

```php
use Anthropic\Messages\Model;

$message = $client->messages->create(
  maxTokens: 1024,
  messages: [['role' => 'user', 'content' => 'Hello, Claude']],
  model: Model::CLAUDE_OPUS_5_6,
);
```

The doubled brackets are the outer array wrapped around one message.